**Why would two nearly identical Claude products end up with different promptable labels?**

Claude Platform classifies an offering as promptable or non-promptable by what its end customers, the people using the product, can actually do, and small product decisions can change that. A shopping assistant that returns catalog listings is non-promptable, yet one that adds Claude's unrestricted replies beside those listings is promptable. Anthropic's examples describe a typical version of each kind of product, and a real one might work differently. A category name such as "support assistant" or "meeting recap" therefore doesn't settle the question. Check what your customers can ask for and what comes back, then classify from that.